The `bootstrapEnabled: false` workaround switches Claude Desktop to the device profile's settings during a configuration outage. For Enterprise Admin Console organizations, it applies only to devices whose profile sets `bootstrapUrl` to the console's address. A device that moved to the console when its user signed in ignores `bootstrapEnabled` and keeps waiting for the console. Users lose unsent messages when the app stops using the console and again when it returns, so have them save those outside the app before each restart. Both restarts can also delete the built-in browser's saved tabs, addresses, and website sign-ins.